An integration with Zoom Contact Center can live inside the Zoom client as a Contact Center app, be embedded in a website, or ship as a native mobile app. Picking among those three surfaces is a choice left to the developer, and each comes with its own implementation advice. The options are laid out in the Contact Center Integration guide of the partner-built Zoom plugin for Claude.